`create_stream(params).accumulate()`, `try_next()`, `text_delta()` and `final_message()` form the full streaming sequence in the Anthropic Rust SDK (beta) for the Claude API. The first call opens a stream that also builds the message. The loop reads each event with `try_next()` and prints whatever text `text_delta()` finds in it. After the loop, `final_message()` hands over the complete message, including usage figures such as `message.usage.output_tokens`.

```rust
let mut stream = client.messages().create_stream(params).accumulate().await?;
while let Some(event) = stream.try_next().await? {
    if let Some(text) = event.text_delta() {
        print!("{text}");
    }
}
let message = stream.final_message().await?;
println!("\n{} output tokens", message.usage.output_tokens);
```